Theme guidance in Anthropic's `build-mcp-app` skill starts from how the host displays an MCP-app widget: the iframe is rendered inside the host's own card chrome. The widget should therefore paint a transparent background, declare its color scheme in a meta tag, and adopt host CSS tokens such as `--color-text-primary`, `--color-text-secondary` and `--color-border-default`, so that it blends in across light and dark themes and across hosts.

```html
<meta name="color-scheme" content="light dark" />
```

```css
:root {
  --ink:  var(--color-text-primary,   #0f1111);
  --sub:  var(--color-text-secondary, #5a6270);
  --line: var(--color-border-default, #e3e6ea);
}
html, body { background: transparent; color: var(--ink); }
```